**How to move a workload from a Claude API key to Workload Identity Federation**

Workload Identity Federation (WIF) replaces a static Claude API key with short-lived Anthropic access tokens, which the Anthropic SDK obtains by exchanging a JWT from your identity provider. The following order of steps makes the switch without downtime.

**Step 1: Set up federation alongside the key.** Create the federation issuer, service account and federation rule in the Claude Console. The rule holds the conditions that an incoming JWT must meet, so confirm that it matches your workload's token. Keep `ANTHROPIC_API_KEY` where it is for now.

**Step 2: See which credential is active.** From inside the workload, run `ant auth status`, the CLI command that names the winning credential source, or read the SDK debug logs. Expect the API key to win at this stage. The SDK takes the first credential it finds among constructor arguments, `ANTHROPIC_API_KEY` / `ANTHROPIC_AUTH_TOKEN`, an explicit `ANTHROPIC_PROFILE`, the federation environment variables, and finally the implicit active profile. The key comes earlier in that list than federation does.

**Step 3: Stop injecting the key.** Take `ANTHROPIC_API_KEY` out of CI secrets, the container environment and shell profiles. Then check again:

```bash
ant auth status
```

The federation source should now be the winner.

**Step 4: Delete the key.** Wait until the workload is running on the federated token, then remove the old key on the API keys page of the Claude Console at `platform.claude.com/keys/api-keys`.